**Catching mistakes in the terminal first**

Kofi has been checking his Claude plugin's files by eye, rereading `plugin.json` for stray commas before he submits it to Anthropic's directory. A command does this faster. From the folder that contains the plugin folder, he runs:

```
claude plugin validate ./<plugin-folder>
```

The command catches formatting and structure problems before he opens the developer portal at claude.ai/directory/manage. A clean result doesn't guarantee a pass in the portal, because the portal's **Validate** step runs more checks than the command does. The directory's checks look at `plugin.json`, the README, the license, and the rest of the plugin folder, so Kofi should work through the plugin pre-submission checklist and review all of those files as well.